**Can an organization export recover chats someone deleted?**

*An employee deleted a project and several chats from our Claude workspace last week. If I, as Primary Owner, run the export today, will they be in there?*

They won't. On Claude Team and Enterprise plans, messages, files, and projects deleted from the account are not included in any organization data export initiated after the deletion. Since your export would start a week after the employee removed the content, it will be missing. The rule holds regardless of how the deletion happened: content removed manually by an individual user and content removed through enterprise retention settings are both excluded.